Yuki's team uses a homegrown language server that occasionally stalls when asked to exit. She would rather Claude Code give it ten seconds and then end the process.

In a Claude Code plugin manifest, `.claude-plugin/plugin.json`, each server config under `lspServers` can set the optional `shutdownTimeout`. Its value is a positive integer giving the milliseconds to wait for a graceful shutdown. When that time elapses, Claude Code terminates the server process. On Claude Code v2.1.333 or later the default is `60000`, or one minute, so Yuki lowers it:

```json
{
  "lspServers": {
    "schema": {
      "command": "schema-ls",
      "extensionToLanguage": { ".schema": "schema" },
      "shutdownTimeout": 10000
    }
  }
}
```

A server that needs more than a minute to exit cleanly calls for a value above `60000`. The unit is milliseconds, so `10` would not mean ten seconds.